How urgent an alert is gets decided in the detection rule that raises it, not in the stored event. When your pipeline converts Security posture activities from the Anthropic Compliance API into Open Cybersecurity Schema Framework (OCSF) 1.6.0 events, it therefore labels all of them Informational, whichever activity they describe. In the event, that label is written as `severity_id` with the value `1`.